**I've used Neon for a while, and a teammate suggested its plugin in the Claude marketplace. I assumed it only handles the Postgres database side of things. Is that right, or does it reach further?**

It reaches further than the database. According to its marketplace listing, the Neon plugin covers seven Neon backend services: Lakebase Postgres, Managed Better Auth, Realtime, Object Storage, Functions, the Data API, and AI Gateway. Postgres appears there under the name Lakebase Postgres, and it is one entry alongside six others. The listing presents all seven as parts of the Neon backend that you manage with the Neon agent skills and the Neon MCP (Model Context Protocol) Server.